# Four kinds of review, four reply patterns

Anthropic's Small Business plugin sorts customer reviews into four kinds in its review-reputation skill and gives Claude a drafting pattern for each.

| Review | What the reply does | What it avoids |
|---|---|---|
| Negative | Names the specific failure, says what changed if something really did, offers a name and a number, then ends | "we're sorry for your experience", "please contact us", invented policies, policy explanations, excuses about a busy season |
| Positive | Stays short and specific, and thanks the customer for the thing they mentioned | A pasted "Thanks for the 5 stars!" |
| Mixed | Answers the praise and the complaint honestly | Replying to the compliment alone |
| Unfair or false | Stays calm, corrects the one factual point, and stops | Going beyond that one correction |

The skill attaches a reason to each pattern. An unhappy reviewer needs to see that they were read, which is why the negative reply starts with the specific problem and takes its four parts in that order. A thank-you has to be clearly written by a person, because identical text under fourteen reviews in a row tells every reader that the responses are automated.

With mixed reviews, the skill observes that owners tend to pick up only the kind words, and readers take that as ducking the complaint. Its model answer covers both halves: "Thanks for the kind words about the install. You're right about the scheduling — we double-booked that Thursday and you paid for it. We've moved to same-day confirmation calls since. — Ray"

An unfair review changes who the reply is for. The skill says the audience is the next customer reading the exchange, who is watching how the business behaves under provocation.